**What the Fable 5 fallback and billing guide demonstrates**

The guide called "Classifier fallback and billing for Claude Fable 5" belongs to the Claude Platform cookbook. It demonstrates two linked actions: detecting that a request was refused, and falling back to another model. It also presents two locations for the fallback, one on the server and one in the SDK. The guide is listed alongside Claude Platform's refusals and fallback examples and is published at https://platform.claude.com/cookbook/fable-5-fallback-billing-guide.